**`display: "updates"` (beta) on Claude Opus 5.6**

`"updates"` is a beta value for the `display` field of `thinking` in Messages API requests to Claude Opus 5.6. It returns a summary of each progress update, which is text between tool calls longer than a sentence or two, and leaves the reasoning hidden. The request must carry the `thinking-display-updates-2026-08-18` beta header. In Python:

```python
thinking = {
    "type": "adaptive",
    "display": "updates",
}
```